`IndexedDB/` and `Local Storage/`, two folders in the application-data directory of Claude Desktop on third-party (3P), can hold data that connectors' MCP Apps save. In Claude Desktop 20.10192.0 or later, when the app deletes a conversation, it also deletes the data that an MCP App saved for that conversation alone. Data that an MCP App shares between conversations can stay.